**Design note: when Claude Code asks, as revised in version 2.1.275**

Claude Code 2.1.275 (September 17, 2026) removed prompts in some places, preserved them in others, and introduced one new confirmation.

*Prompts removed.* Routine runs, both the scheduled kind and those started with Run now, gained the ability to save data to an artifact and republish its page without asking, provided the user can edit that artifact. An artifact here is a page that Claude publishes with the Artifact tool. Pasted and attached images began to be saved in a place where Claude can open them as files with no permission prompt, and this covered Desktop and VS Code too.

*A check skipped.* In auto mode, Claude in Chrome stopped applying the extension's per-site check to calls that the classifier had approved. Bypass mode already skipped that check. The change fixed the "Permission denied" error that `browser_batch` returned after a redirect.

*Prompts kept.* Three artifact cases were left out of the routine change and still asked: public artifacts, first publishes and deletes.

*A prompt not repeated.* When a container restarted while a permission prompt in a hosted session was unanswered, the session kept that prompt up. Before the release it asked again.

*A confirmation added.* Signing in through a Claude apps gateway gained an account step. If the gateway names the signed-in account, the user confirms it before the credential is saved, and `/status` displays it afterward. At the other end of a session, `/logout` was updated to end the session on the gateway as well, but only on gateways that advertise token revocation.